**An annotated script: one stored report, summarized by Claude**

This Python program stores a PDF with the Claude Files API and passes it to `claude-opus-5-6` through the Messages API. It needs `anthropic` SDK 0.124.0 or later, sends no beta header, and does not apply to Amazon Bedrock or Google Vertex AI, where the Files API is unavailable.

```python
import anthropic

client = anthropic.Anthropic()

uploaded = client.files.upload(                                    # A
    file=("report.pdf", open("report.pdf", "rb"), "application/pdf"),
)

response = client.messages.create(                                 # B
    model="claude-opus-5-6",
    max_tokens=16000,
    messages=[{
        "role": "user",
        "content": [
            {"type": "text", "text": "Summarize the key findings in this report."},
            {
                "type": "document",                                # C
                "source": {"type": "file", "file_id": uploaded.id},
                "title": "Q4 Report",
                "citations": {"enabled": True}
            }
        ]
    }],
)
for block in response.content:                                     # D
    if block.type == "text":
        print(block.text)
```

**A.** The tuple has three positions: filename, content and content type. An open binary file object passed alone is also accepted as `file`.

**B.** The user turn holds two content blocks, one with the instruction and one with the document.

**C.** A `document` block serves PDFs and text documents. Its `source` points at the stored copy by ID. The `title` line and the `citations` line can each be removed, since both are optional. Keeping `{"enabled": True}` enables citations.

**D.** The reply arrives as a sequence of blocks in `response.content`. The loop prints only those whose `type` is `"text"`.

Step A runs once even when many requests need the report. A second or third `client.messages.create` call reuses `uploaded.id`, which spares a re-upload. The report's content is billed as input tokens when messages use it.